Subtitle files arrive at a film festival's screening desk with timing errors and misspelled names. A developer automating the fixes plans to define three tools of his own: one to run commands, one to open a file and one to change lines.

None of the three is necessary once the Claude API's code execution tool is declared:

```json
{
  "type": "code_execution_20260120",
  "name": "code_execution"
}
```

That single entry automatically gives Claude two capabilities inside a sandboxed container on Anthropic's infrastructure. `bash_code_execution` runs shell commands, such as a script that shifts every timestamp. `text_editor_code_execution` creates, views and edits files, which covers correcting the names. The developer declares neither one separately. In the response, shell output appears in `bash_code_execution_tool_result` blocks, where `return_code` shows success or failure, and file operations appear in `text_editor_code_execution_tool_result` blocks.